Late on a Sunday, Marcus, who drives a delivery route by day and attends law school in the evenings, opens a chat and types, "what's on the exam?" He has the law-student plugin from Anthropic's claude-for-legal repository installed and wonders which of its tools fits the question.

That phrase is one of the cues for the plugin's exam-forecast skill. The skill's description says to use it when the user says "what's on the exam", "analyze past exams" or "predict the exam", or when the user shares past exams. Marcus could also have pasted an old Torts final. The skill analyzes past exams from the same professor for recurring patterns and forecasts likely emphases. It can also be called directly as `/law-student:exam-forecast`. Even when the cue is "predict the exam", the skill treats its result as a forecast, not a prediction.